# Design note: two shell commands that Claude Code declines to run

Claude Code can decline a shell command because of what the command contains, or because of where it would run. In both cases below, the command doesn't execute and the message says how to proceed.

## Refusal based on content

A command sent to the PowerShell tool is rejected when it holds U+FEFF (byte order mark) or U+180E (Mongolian vowel separator). Both characters are invisible. The error says the character can be removed, the text that depends on it can live in a file the command reads, or the character can be written as `$([char]0xFEFF)` or `$([char]0x180E)` within a double-quoted string.

## Refusal based on location

After Claude Code restarts, a command you had already approved may go unrun, and Claude receives a result that begins:

```text
This call was not run. Claude Code could not confirm that the shell is back in the directory where it was approved.
```

The next sentence gives possible reasons: the directory may be gone or replaced, it may lie outside the directory where the session started, or Claude Code may need approval to enter it or may not be allowed to examine it. That sentence has an alternative form:

```text
It does not keep track of that directory across a restart in a session that has been in a worktree.
```

The message then reports the shell's current directory and tells Claude that, if the command still makes sense, it should `cd` to the directory it was meant for and repeat the call. The repeated call may need approval again. Your part is to let Claude continue and to answer that prompt if it appears.